The IT team at a law firm is building an onboarding tool and wants it to set a monthly Claude spending cap for the whole paralegal group in one call. The developer finds `POST /v1/organizations/spend_limits` in the Spend Limits API and plans to pass a group as the target.

That endpoint won't take a group. It accepts only `scope.type: "user"`, where `scope` identifies whom the spend limit applies to. Defaults for a seat tier, a group, or the entire organization are configured in claude.ai settings.

The work splits accordingly. The paralegal group's default gets set in claude.ai settings, and the onboarding tool uses the API for individual exceptions, with a scope such as `{"type": "user", "user_id": "user_01AbCdEfGh"}`. These calls work for Claude Enterprise organizations only and need an Enterprise Admin API key that has the `write:spend_limits` scope.